A furniture shop assistant knows that a bookshelf's page needs another picture, but the photographer has not taken it yet. He wants the need recorded while the text is being improved. The catalog-listings skill, part of the merchant agent in Anthropic's anthropics/commerce-agents repository, handles this with an image callout written as text.

The skill tells Claude to write the callout as a description of the shot to add and what it should show. For the bookshelf, that could be a note proposing a side view that shows the depth of the shelves. The skill pairs this with a prohibition: Claude is not to write the listing as though the photo exists. A phrase in the description pointing shoppers to that side view would break the rule while the picture is still missing.